The plugin path entered in the Claude plugin directory's developer portal locates the plugin inside its repository, and it has two requirements. Each folder on the path must be named with letters, digits, dots, hyphens, and underscores only. The path must also be typed with the same capitalization that the repository uses. Breaking either requirement stops validation before a report exists, with the error **Couldn’t validate that repository**.